To find the ID of a Terraform-managed Claude skill's newest version, read `latest_version_id`; for the time that latest version was last updated, read `updated_at`. The skill's origin appears in `source`, where a skill that Terraform manages shows `custom`. The remaining values are `id`, `type`, `created_at` and `source_sha256`, a map of hashes for files uploaded from disk. All seven are read-only attributes of `anthropic_skill` in the Anthropic Terraform provider.